In a treasury analyst's forecast, cash rises in the very quarter when the company makes a large equipment purchase. Every formula calculates without an error, and he cannot see what went wrong.

One likely place to look is the sign on the outflow. The audit-xls skill, which guides Claude's spreadsheet audits in the earnings-reviewer plugin of Anthropic's GitHub repository anthropics/financial-services, notes that sign convention errors are extremely common. A sign convention is the choice of whether an item such as a cash outflow is entered as a positive or a negative number.

The skill also checks signs directly when auditing a whole workbook, which it calls model scope. On the cash flow statement, the signs of working capital changes must match the balance sheet movements in receivables, payables and inventory. For 3-statement models, it lists working capital changes with the wrong sign as a specific bug.